Batch actions in the Claude API's computer use and browser use toolsets treat `cache_control` markers as a group. Any member `tool_use` or `tool_result` block in the turn may carry the prompt caching marker, but it takes effect at the end of the batch, wherever it was placed. Several markers in the same batch therefore behave as one breakpoint. Every one of them still counts against the four breakpoints a request is allowed, so use no more than one per turn.